Attaching a customer-managed encryption key (CMEK) on Claude Platform has a second effect besides encryption: it locks the data retention setting of the workspace that receives the key. CMEK refers to a key that lives in the customer's own key management service. The attach action can't be undone, so the workspace's retention setting should be checked before the key is attached.